A chess-coaching bot on `claude-opus-5-6` resends a conversation that ends in a half-finished `thinking` block, hoping the analysis will carry on. The Claude API replies with a 400 and `resumption_token_required`.

With Resumable Messages (beta, header `resumption-2026-10-08`), this code appears when a request has no resumption token while `messages` ends in an incomplete `thinking` block, a server tool call or a server tool result. On a message thread it also appears when a continue request from a paused response has empty `messages` and no token.

Including the token fixes it. If the bot has none, it continues without one: it retries an earlier resuming request before that token expires, starts the turn again, or prepares the turn and adds a `user` message.